Fatima handles finance for an agency whose staff use Claude in shared Slack channels. She has learned that account managers can speed up a conversation with a short command, and she needs to know whether that cost lands on the person who typed it or on the company.

The command, `@Claude !fast`, turns on fast mode in Claude Tag, which gives a thread faster output at a higher cost per token. A channel thread in fast mode bills to the organization, the same as other channel work, but at the fast mode rates. Fast mode draws from usage credits. Once an Owner allows it, any member who can message Claude in a channel can turn it on for a thread there, so Fatima should count that spending in the organization's budget. On the Team and Enterprise plans the setting is off by default.